**What does a recommended fix look like in practice?**

*I'm evaluating risk detection for self-hosted Claude Managed Agents and would like one concrete case, from flag to remedy.*

Take a support triage agent. A ticket arrives with instructions hidden in it, the agent follows them, and the session is marked high-risk. The remedy in that case is to turn off the tools that the agent doesn't need. An administrator can make the change by clicking **Open agent**, or send the prompt under **Fix with Claude Code** to Claude Code. Sessions that already exist hold on to their original tools, so they need updating as a separate step.